IDE integration was the only dimension on which Claude did not win in a head-to-head trial of two AI coding tools held in mid-2025. Over 30 days, Claude Code and a competing tool worked on real tickets in Java and Spring services and were judged on documentation, test generation, multi-file context understanding, adherence to internal patterns, refactoring and code generation quality. Anthropic's case study reports that this structured evaluation was conducted by Satispay.